**Two files in one skill, but only one is readable in state. Why the difference?**

*Here's an excerpt from my `anthropic_skill` resource. State shows the note's full text, while `SKILL.md` appears as a string of gibberish.*

```hcl
file {
  path   = "my-skill/SKILL.md"
  source = "my-skill/SKILL.md"
}

file {
  path    = "my-skill/notes.md"
  content = "Use short headings."
}
```

The two `file` blocks use different arguments, and the Anthropic Terraform provider (beta) stores them differently. `content` is text written in the configuration, and Terraform state keeps that text in plain form. `source` is the path of a file on disk, and state keeps only that file's hash, which is the string you're seeing for `SKILL.md`. Each `file` block sets exactly one of the two. To leave just a hash for the note as well, move its text into a file on disk and switch the block to `source`.